A business development representative has heard that a colleague uses a Claude plugin to research organizations. Her own job involves reaching individual people, so she asks whether the plugin deals only with companies or has anything for contacts as well.

The plugin is Phoenix by HG Insights, and its tool list in the Claude marketplace answers her question. Of the 15 tools, 12 begin with the prefix `company_`, for example `company_search`, `company_intent` and `company_contracts`. The remaining three fall outside that group. Two are contact tools, named `contact_search` and `contact_enrich`, and the last is `web_search`. Most of the Phoenix toolset is therefore named for company-level data, but contacts and the web each have a place in the list.